**plugin-dev version history**

The plugin-dev plugin (Plugin Development Toolkit) for Claude Code lists two versions in its README. Version 0.1.1 was the initial release, and it came with seven skills and three validation agents. Version 0.1.2 changed two reference examples for MCP (Model Context Protocol), so that they run a bundled server instead of an npm package.